While browsing a bucket used by a Claude-powered recipe planner, an operations developer worries about one identity that can add delete markers. She wonders whether it can wipe object versions for good.

That identity is the `maintenance` IAM role, one of the roles Anthropic uses for Enterprise Frontier Safeguards customer-owned storage on Amazon S3. This beta feature keeps Sealed Safety Data in your own bucket. The role never removes an object version.

Its permissions are these:

- It reads and writes objects under `slab/`, `media/`, and `slab-manifest/`, and adds delete markers to them.
- It reads the bucket's configuration and the inventory reports under `inventory/`.
- It lists those four prefixes.
- It can list unfinished multipart uploads anywhere in the bucket.
- It holds `kms:GenerateDataKey` and `kms:Decrypt` on the bucket's KMS key.

Her notes can record delete markers as allowed and version removal as outside this role.